Violins, cellos and keyboards are all that a musical instrument rental shop carries, and its developer wants the website assistant to stay with that list when someone asks about drum kits. Written guardrails, the dos and don'ts in a Claude support prompt, address this. Anthropic's customer support agent guide devotes two rules of its `ADDITIONAL_GUARDRAILS` Python string to the company's catalog:

```text
1. Only provide information about insurance types listed in our offerings.
2. If asked about an insurance type we don't offer, politely state
that we don't provide that service.
```

Rule 1 limits what the assistant discusses, and rule 2 says what to do with anything outside that limit. The car insurance example, built on Claude Opus 5.6, lists its offerings in static context within the same prompt. The rental shop would list its instruments there and reword both rules around instrument types.